**Q: Vault deleted on the Claude API platform. Do its credentials survive? How is it logged?**

The credentials don't survive. A vault, the workspace-scoped container for credentials that agents use to reach external tools, takes its stored credentials with it when it is deleted, and the deletion is permanent.

The Compliance API activity feed (`GET /v1/compliance/activities`) logs the event with the type `platform_vault_deleted`. Its `vault_id` field identifies the deleted vault with an ID such as "vlt_01HX...". Seeing this activity therefore tells you two things: that vault is permanently gone, and so is every credential it was storing. Archiving is a different action with a separate type, `platform_vault_archived`, which records that the vault was archived and its credentials were archived with it.